A freelance web developer has just inherited a client's booking site. The repository has no testing in place, and before planning anything he needs an answer to a basic question: does the thing even come up?

The Qlane connector in the Claude marketplace covers both of these first steps. According to its listing, a user can set up testing for a repository and check that the app starts, and can do both from a conversation. Qlane runs the app and tests it in a real browser, so a working start is the natural thing to confirm first.

After adding Qlane to Claude, he asks in the chat to set up testing for the booking site's repository, then asks for a check that the app starts. The connector's tool list includes `list_source_repositories`, `create_project`, `create_environment` and `get_boot_check`.